A developer of a wine-pairing assistant files a bug against her own code. Conversations begin on Claude Sonnet 5.5, some are later routed to a different model, and those responses carry entries she has not seen before: `model_binding_mismatch`. She fears extra charges and failed requests.

These entries come from the model check in preserved thinking, the Claude API mechanism that verifies replayed `thinking` blocks. They appear when a conversation moves to a model that cannot read an earlier block. They are expected, they are not billed, they do not point to a bug in the app, and they have not produced a 400 in any test to date.

The reasoning in those blocks is still lost, though. She can close the bug, but her report should state the `model_binding_mismatch` count next to, and separate from, the `prefix_binding_mismatch` count that measures history edits.